At a payroll company, an intern, a senior account manager, the marketing director and the brand team have each written down how the company should sound. The chief of staff wants to know whose word counts most.

Tribe AI's Brand Voice plugin for Claude Cowork weighs authorship through the authority factor in its discover-brand source ranking, worth 20% of the score. The premise is that higher organizational authority indicates more trustworthy brand definitions. Material authored by the official brand team or the C-suite scores 1.0. Marketing leadership scores 0.7. Team leads or senior ICs (individual contributors) score 0.4. An individual contributor or an unknown author scores 0.2. Here the brand team's document earns 1.0, the director's 0.7, the senior manager's 0.4 and the intern's 0.2, as would any unsigned file.